An engineer evaluating multi-agent designs wonders how a broad question about an industry gets divided among several workers instead of handled in one long search. The `/market-trends` command in the research-agent demo of anthropics/claude-agent-sdk-demos answers this under its Research Approach heading:

```markdown
Spawn researchers for:
- Industry reports and analysis
- News and recent developments
- Expert commentary and predictions
- Data and statistics
```

The division is by kind of material: reports, news, expert views and numbers. According to the demo's README, a Researcher is a subagent with the `WebSearch` and `Write` tools that gathers information from the web. The Lead Agent spawns Researchers in parallel, and each one saves its findings to `files/research_notes/`.